The thinking block at the start of an assistant turn has to go back to the Claude API when a request uses extended thinking (`budget_tokens`). Return the assistant turn whole, with that block first. Doing so fixes the case where a response arrives with no thinking block and no error, because the API disables thinking whenever the turn in progress doesn't open with one.